The founder of a small analytics firm likes the answers that the top Claude model gives, but the token bill for running every step through it worries her. She wonders whether a cheaper model could do most of the labor while the stronger one supplies direction. That arrangement has a name: the advisor strategy, a model orchestration pattern that Anthropic walks through in its webinar "Building on the Claude Platform: Claude Fable 5 and model orchestration patterns." The roles are split in two. A smaller, cheaper model does the work, and Claude Fable 5 sets the strategy. According to Anthropic, the pattern often matches frontier-level results at a fraction of the token cost. The claim says "often," so it does not promise a match on every task she runs.